Viktor, a technical writer helping an engineering team, has produced a careful paragraph for Claude's project notes on how sign-in tokens work. It opens with a definition and a standards reference, and it is still growing.

The claude-md-improver skill in Anthropic's CLAUDE.md Management plugin has update guidelines that list verbose explanations among the things not to add to CLAUDE.md. Their bad example is a paragraph explaining what JSON Web Tokens (JWT) are, citing RFC 7519 before it reaches the project's own algorithm. Their good example is a single line:

```markdown
Auth: JWT with HS256, tokens in `Authorization: Bearer <token>` header.
```

That line keeps the project's specifics: the token type, the algorithm and the header. Since the guidelines treat the context window as precious, Viktor drops the background and keeps one line of his own.